The use-in-commerce check in `/ip-legal:portfolio --audit`, from the ip-legal plugin in Anthropic's claude-for-legal repository, applies to trademarks only. According to the portfolio skill, a §8 trademark declaration requires use in commerce. The audit therefore flags any mark approaching its §8 whose use is uncertain or whose record is flagged:

```
use_in_commerce: false
```

Such a mark needs either a use audit before filing or an excusable nonuse declaration.